**VS Code extension 2.1.304 and feature-flag fetching**

Extension version 2.1.304 is the threshold for mod drawings in Claude Code VS Code sessions that don't fetch feature flags. Below that version, the extension draws nothing for mods (plugins that add drawings and behavior through hooks) in such sessions. Sessions on Amazon Bedrock, Google Cloud's Agent Platform, or Microsoft Foundry skip the fetch, and so do some others, such as a Claude apps gateway session. Either update the extension, or run `claude` in VS Code's integrated terminal instead.